"Did we lose anything?" asks the product lead of a garden-design assistant, three hours into a failure that left the team's Google Cloud KMS unreachable. The developer has to answer for both old and new data.

The assistant's Claude Platform workspace uses a customer-managed key (CMEK): Anthropic encrypts data with a key that the team holds, with access through Enterprise Frontier Safeguards (beta) or Enterprise Data Controls. During an outage of the key management service, what's already stored is unchanged. Once the key stops working, however, Anthropic can't decrypt what the key protects until the service can be reached again.

New records fare differently. Any record that Anthropic can't encrypt during the outage isn't kept. The developer can report that earlier data is intact but locked for now, and that records from the outage may be missing. Restoring access to the key management service ends the lockout.